**Skill categories in the Zoom Contact Center API**

Skill categories have their own endpoints nested under the skills path of the Zoom Contact Center API. The collection `/contact_center/skills/categories` accepts GET to list categories and POST to create one. An individual category, identified by `skillCategoryId`, accepts GET, PATCH and DELETE to read, update or delete it. The operation IDs, as listed in the Zoom plugin's Contact Center inventory, mix lowercase and uppercase initials:

```
GET    /contact_center/skills/categories                    listSkillCategory
POST   /contact_center/skills/categories                    SkillCategoryCreate
GET    /contact_center/skills/categories/{skillCategoryId}  getSkillCategory
PATCH  /contact_center/skills/categories/{skillCategoryId}  SkillCategoryUpdate
DELETE /contact_center/skills/categories/{skillCategoryId}  SkillCategoryDelete
```